**Our admin controls plugins and hasn't turned on the Finance one yet. Am I stuck until they do, if I want variance commentary out of Claude Cowork?**

No. The Finance plugin is optional for variance commentary. If an admin manages plugins and it isn't available to you yet, skip it and type a plain prompt in Claude Cowork asking for the commentary, which works without the plugin.

Once you do have it, the plugin gives you a ready starting point. It streamlines finance and accounting workflows, from journal entries and reconciliation to financial statements and variance analysis, and it ships with the `/variance-analysis` skill along with seven other close-week skills.